**A purpose line plus an exact command**

"Apply field values to PDF" is all the description that one utility script receives in an example Agent Skill for PDF forms. A utility script is a pre-made program bundled with the Skill, and the short purpose line is followed by the exact invocation for Claude to run:

```bash
python scripts/fill_form.py input.pdf fields.json output.pdf
```

The script documented in this compact way is `fill_form.py`.